**Q: I like short, firm instructions. Why do skills built for Anthropic's Small Business plugin spend words on reasons when they could just give the order?**

The plugin's skill authoring reference asks for reasons because of what happens at the edges. By its account, a skill that says "always check X" gets followed literally and breaks on the edge case. A skill that says "check X, because Y happens otherwise" gets handled sensibly when the situation is slightly different.

The same idea appears in the plugin's template for a `SKILL.md` body. Each step says what to do and explains why where the reason isn't obvious, and each entry under "What not to do" pairs the mistake with why it matters.